**The sandbox comes from our SSH host's own managed settings, not from our policy. No warning and no Sandbox row in `/status`, so we're good?**

Silence isn't proof that the sandbox runs. When your Claude Desktop policy has no sandbox, version 4.16336.0 or later reports only two states for a host-enabled sandbox: `cannot_start` and `unsupported`. They use the same messages, `/status` value, and collector event as for a policy sandbox. The **Sandbox** row appears only after such a report, so its absence confirms nothing. To be sure, have the user ask Claude to run the two commands under "Check that sandboxing works". After fixing a reported problem, check the result in a new session.